The beta header `server-side-fallback-2026-07-01` belongs to server-side fallback on Claude Platform. With this feature, the Claude API takes a request that one model has refused, retries it on another model, and sends the caller a single response. Its status is beta on both platforms that offer it: the Claude API and Claude Models on Google Cloud (Anthropic managed).